**We run Claude Code through a gateway. Do the prompt cache stats still work, and can I put them in my status line?**

*I figured the cache numbers needed a direct connection to Anthropic's API.*

They don't. Claude Code builds the `Prompt cache (main)` line in `/usage` from the cache token fields in the API's responses, which is why it works on every provider and gateway. The line requires Claude Code v2.1.251 or later and covers only the main conversation, not subagents. If no response has reported cache tokens, it ends with `no prompt caching reported by the API`.

For your status line, a script can read those same numbers from the `prompt_cache` object, so you can see them without opening `/usage`.